**Opening a task and running a tool in the latency eval**

To put the claim record into the opening user message of a task in the Claude Cookbooks latency eval, a loop turns on `prefetch`, which for quote tasks adds page 1 of the estimate as well. When the model then asks for a simulated tool, the loop gets the result back as a string, and a string beginning `"ERROR: "` signals bad input. The `desk_agent` package handles these two steps with `first_turn` and `call_tool` respectively:

```python
first_turn(item, *, prefetch=False, big_pages=False)
call_tool(item, name, args, *, big_pages=False)
```